Terraform has just finished on a recruiting-software developer's machine, and the work lives in a temporary downloads folder that he normally wipes at the end of the day. He wants to confirm the new Google Cloud Storage bucket right away and then clean up.

With customer-owned storage in Enterprise Frontier Safeguards (beta), both plans need adjusting. After applying `customer-bucket-setup-gcs.tf`, wait 10 minutes for the grants to take effect. Then either click **Test setup** in the Claude Console and wait for **Ready**, or activate the bucket through the Admin API, for example with the Python SDK:

```python
client = anthropic.Anthropic()

storage = client.beta.organization.external_storage.activate(
    "estrg_01SDCCSbTxrXDpWc1phhtcfK"
)
```

Before either check, he should save the full `terraform apply` command and keep the whole Terraform folder. The Claude Console stops showing that command once the test passes or the bucket is activated.